The iManage Work Connector for MCP has four workspace-related tools among the 14 it offers. They are `get_recent_workspaces`, `get_workspace_profile`, `get_workspace_templates` and `search_workspaces`. The connector, shown in the Claude marketplace under the title iManage Work, is described there as securely connecting governed iManage content to Claude.